`s3:prefix` is the condition that bounds object listing, role by role, in Anthropic's Enterprise Frontier Safeguards (EFS) CloudFormation template for a customer-held Amazon S3 bucket. Every prefix below also applies under `safeguards-data/`.

- Read: `s3:ListBucket` and `s3:ListBucketVersions` for `slab/*`, `media/*` and `slab-manifest/*`.
- Maintenance: `s3:ListBucket` alone, for those three and `inventory/*`.
- Media-erasure: `s3:ListBucketVersions` for `media/*`.
- Verify: `s3:ListBucketVersions` for `verify/*`, with a separate `s3:ListBucket` grant for `inventory/*`.